**`SSH not configured, cloning via HTTPS` in Claude Code plugin commands**

`SSH not configured, cloning via HTTPS` is a notice that Claude Code can print while you work with plugins. It is not a failure by itself: when the command you ran succeeded, you can ignore it. It matters only if the command failed on a private repository. In that case, set up a git credential helper that stores a token for `https://github.com`.